BAA stands for Business Associate Agreement, and HIPAA BAA coverage does not currently extend to Claude Managed Agents (beta), Anthropic's pre-built agent harness. The reason lies in its stateful design: conversation history, sandbox state and outputs are stored server-side for long-running sessions. The "not eligible" HIPAA status applies to all Managed Agents sub-features, with none carved out.